**`"type": "tool_reference"` and the wait tool**

`tool_reference` is the form a `tool_addition` block uses to name the async wait tool in the Claude Messages API:

```json
{
  "type": "tool_addition",
  "tool": { "type": "tool_reference", "name": "wait" }
}
```

The reference points to the wait tool's entry in the request's `tools` list. It supplies no definition, and a `tool_addition` block isn't able to define the wait tool. Adding the tool back mid-conversation therefore depends on that `tools` entry being kept.